Support staff at an online retailer see only "unknown problem" when certain Claude requests fail. The Java developer responsible keeps a table that turns each kind of failure into a readable message, and the table has not been updated since early December 2026.

Three releases of the Anthropic Java SDK added error codes that the table lacks. Version 3.24.0 (2026-12-16) added `organization_mcp_servers_disabled` and `organization_media_urls_disabled`. Version 3.25.0 (2026-12-18) added `schema_compilation_rate_limit_exceeded`. Version 3.26.0 (2026-12-21) added `cmek_not_approved`, which applies to message creation.

He upgrades to 3.26.0 or later, which includes all four of these additions, and gives each code its own row in the table. The handling for `cmek_not_approved` goes in the code path that creates messages.